**Knowing when it is safe to validate balances after a TRES Finance commit**

Two conditions would signal that a data-collection commit has finished: each targeted wallet's `internalAccount.status` has returned to `READY`, and `lastSyncedAt` is later than the moment the commit was triggered. Polling until both hold, then telling the user that running balance validation is now safe, is an optional waiting step that has been proposed and not built. It appears as a "Future enhancement (not implemented in v1)" in tres-data-collection-commit, the TRES Finance plugin skill whose current version exits as soon as it triggers the job.